Audio-guide scripts for a city museum come from a Go service that calls Claude. The developer wants the writing model to have another Claude model available for advice, and is scrolling through the SDK's types looking for the right struct and the switch that turns it on.

The advisor tool (beta) takes two pieces in the Go SDK. The first is the declaration: the `OfAdvisorTool20260301` variant of `anthropic.BetaToolUnionParam`, holding an `&anthropic.BetaAdvisorTool20260301Param{}` whose `Model` field names the advisor model.

```go
Tools: []anthropic.BetaToolUnionParam{
    {OfAdvisorTool20260301: &anthropic.BetaAdvisorTool20260301Param{Model: "claude-opus-5-6"}},
},
```

The second is the constant in `Betas` that enables the tool for the request:

```go
Betas: []anthropic.AnthropicBeta{anthropic.AnthropicBetaAdvisorTool2026_03_01},
```

Both go in the `anthropic.BetaMessageNewParams` passed to `client.Beta.Messages.New`. The advisor must be >= the executor, meaning the request's top-level `Model`. An invalid pair gets a 400.